A Claude organization can recommend its shared artifacts to each member, and it can show members achievements and rankings for those artifacts. Each behavior has its own setting and its own entry in Compliance API organization settings updates. The recommendation setting is logged as `artifact_personalized_recommendations_enabled`. The Achievements setting does not have the word "achievements" in its identifier, which is `artifact_badges_enabled`.

```json
{
  "type": "artifact_badges_enabled",
  "previous_value": true,
  "current_value": false
}
```